# How to archive a service account with curl in the Claude API

**Step 1: Get the right credential.** The Archive Service Account endpoint needs an OAuth access token that carries the `org:admin` scope. Obtain one by running this command, or through a workload identity federation rule:

```bash
ant auth login --scope org:admin
```

Admin API keys are not accepted by this endpoint.

**Step 2: Identify the account.** Put the ID of the service account (a named non-human identity in your organization) into `SERVICE_ACCOUNT_ID`. This string fills the `service_account_id` path parameter of `POST /v1/organizations/service_accounts/{service_account_id}/archive`.

**Step 3: Send a POST with an empty body.**

```bash
curl https://api.anthropic.com/v1/organizations/service_accounts/$SERVICE_ACCOUNT_ID/archive \
    -X POST \
    -H 'Content-Length: 0' \
    -H 'anthropic-version: 2026-10-21' \
    -H "Authorization: Bearer $ANTHROPIC_API_KEY"
```

Despite its name, the variable `ANTHROPIC_API_KEY` must hold the OAuth access token from step 1 here. The `anthropic-version` header is an optional string.

**Step 4: Read the result.** Success is HTTP 200 with a `ServiceAccount` object. An example response looks like this:

```json
{
  "id": "svac_01SDCCSbTxrXDpWc1phhtcfK",
  "archived_at": "2019-12-27T18:11:19.117Z",
  "archived_by_actor_id": "archived_by_actor_id",
  "created_at": "2024-10-30T23:58:27.427722Z",
  "created_by_actor_id": "created_by_actor_id",
  "description": "description",
  "name": "ci-deploy-bot",
  "organization_role": "admin",
  "type": "service_account",
  "updated_at": "2024-10-30T23:58:27.427722Z",
  "updated_by_actor_id": "updated_by_actor_id"
}
```

Check that `id` and `name` match the account you meant to archive, and that `type` reads `service_account`. The request is rejected with HTTP 400 instead if a live (non-archived) federation rule still targets the account.